Disabling thinking did not give the lowest output token total when Anthropic tested Claude 4.6 models on UI automation tasks. A small amount of reasoning cut mistakes and retry cycles enough that total output tokens fell below the no-thinking figure, with accuracy equal or slightly better. In its computer and browser use best practices article dated May 13, 2026, Anthropic identified the setting that produced this result as low effort.